**Rolling upgrades in MCP SEP-2322: asking only for the missing input**

The rolling-upgrade use case in Model Context Protocol proposal SEP-2322 (created 2026-02-03, Final) covers a tool call whose retry reaches a newer server version. In its example, the old version requested inputs keyed "github_login" and "google_login", while the new version needs "github_login" and "microsoft_login". The new server replies with another incomplete response that requests only "microsoft_login". It also puts the "github_login" answer into `requestState`, an opaque string the client echoes back, so the client does not need to prompt the user for that information a second time.